**Both offerings run through Google Cloud, so I figure our regional endpoint and every feature we use will behave identically after moving to Anthropic managed. Safe assumption?**

Verify both before relying on that. When code migrates from Claude Models on Google Cloud (Google managed), go through each feature it uses and check it against the feature support list for Claude Models on Google Cloud (Anthropic managed).

Location needs its own look in your case. Anyone calling a regional or multi-region endpoint on the Google managed offering today should check which location Claude Models on Google Cloud (Anthropic managed) uses, rather than expecting the current endpoint choice to apply there.